**Knowledge to draw on or a task to carry out: two kinds of Claude Code skill**

Some reusable content exists so that Claude can draw on it over a whole Claude Code session, such as a team's API style guide. A skill written for that purpose is called a reference skill. Other content directs Claude to perform one particular task, for instance running the deployment workflow when someone types `/deploy`. That type is called an action skill. Both are skills; they differ in whether they inform Claude or instruct it to act.